**From code editors to autonomous engineers**

AI help with programming takes several forms in the Powered by Claude directory on claude.com. An AI-powered editor made by Anysphere is listed as Cursor. Writing, running and testing code autonomously is what the directory attributes to Devin, described as an AI software engineer. Software development agents that automate coding tasks are being built by Factory. General AI-powered coding assistance and development tools, meant to help developers write code faster, come from Augment Code.